A Safety Case in Enterprise Frontier Safeguards (EFS) isn't always limited to one customer. Even when it names a single customer's user profile, it can list messages from the platform's other customers. Before showing it to the named customer, the platform keeps only the messages that it sent with that customer's user profile. To find which customer a message belongs to, the platform looks up the message ID in its own log of message IDs.